Premium-priced requests can appear after a migration from Claude Opus 4.6 to Claude Opus 5.6 even though only the model ID changed. A leftover fast mode parameter can be responsible. Claude Opus 4.6 can take it and still run at standard speed, whereas Claude Opus 5.6 bills such requests at premium prices in places where it offers fast mode. To keep standard speed, search the code for `speed: "fast"` and delete the `speed` parameter.